**Am I right that employment-legal tracks the current matter with a single line in CLAUDE.md rather than some separate state file?**

Correct. For the matter-workspace skill in the employment-legal plugin of Anthropic's claude-for-legal repository, the `Active matter:` line under `## Matter workspaces` in the practice-level CLAUDE.md (the plugin's practice profile) is the single source of truth for which matter is active. No separate state file exists. Running `/employment-legal:matter-workspace switch <slug>` edits that line to name the chosen matter by its slug, or short identifier:

```
Active matter: <slug>
```

Running `/employment-legal:matter-workspace none` detaches from any matter by setting the value of `Active matter:` to `none — practice-level context only`. To see which matter you are on, that line is the place to look.